Before an agency adopts a new research tool, its head of analytics wants to know how much data stands behind it. The agency's clients sell in many countries, so he asks about geographic coverage as well as the sheer number of search terms, websites and links.

For the Semrush plugin, which can be added to Claude, the Claude marketplace listing gives four figures. It says that Semrush gives access to 28.6 billion keywords, 808 million domain profiles, 142 geo databases and 43 trillion backlinks, which are links from one site to another. The listing writes these as "28.6B keywords, 808M domain profiles, 142 geo databases, and 43T backlinks" and calls them "the data behind every SEO, competitor, and market decision worth making." Of the four numbers, the 142 geo databases speak to his question about geography. In his notes he records all four as the listing's own claims.